**I approved a script, then got prompted again on the same site. Is the sample's cache broken?** *I copied Anthropic's `confirm` example for the Python browser toolset.*

Probably not. The example for Claude's beta browser toolset remembers approvals narrowly:

```python
key = (name, page, detail)
if key not in granted and ask_user(question):
    granted.add(key)
return key in granted
```

Here `name` is the member, `page` is the tab's URL, `detail` is the call's input as escaped JSON, and `granted` is a set. A call skips the question only when all three parts match an earlier approval. Changed input, or another URL on the same site, forms a new key and prompts again. Refusals aren't stored, so a refused call is asked about again. Tabs without an `http` or `https` URL skip this cache and prompt every time.